**One settings form, two changes, neither saved**

The admin page of a help-desk product saves everything in one request. A manager raises the spending cap and edits the agent's setup while thousands of old tickets are being tagged. The save returns 400, and the cap hasn't changed either.

The tagging job is a workflow run, a background multi-agent job in Claude Managed Agents (beta). While any run is open, even a paused one, updating the session's `agent` returns 400 with `error.details.error_code: "workflow_run_open"`. A request that also carries other fields, such as `budget`, is rejected whole, so the budget change needs a request without `agent`.

For the `agent` change, wait until every run has its `workflow_run.status_ended`, or ask the agent to stop its runs. Updating the underlying agent is still accepted during a run, but the session keeps its own copy.